# Peering Numbers and Provision Templates in Zoom Phone's Granular Scopes

The Zoom plugin for Claude, kept in the GitHub repository anthropics/knowledge-work-plugins, includes a reference file at `partner-built/zoom-plugin/skills/oauth/references/granular-scopes.md`. It pairs Zoom API endpoints with granular OAuth scopes, which are colon-separated permission strings such as `phone:write:peering_number:admin`. Each string reads as a product (`phone`), an action (`read`, `write`, `update` or `delete`), a resource and, in many cases, a final suffix of `:admin` or `:master`.

Whether a suffix is always present depends on the group of endpoints. For the Zoom Phone groups Provider Exchange, Provision Templates, Reports and Routing Rules, the file gives only `:admin` and `:master` scopes. Most endpoints in the Recordings and SMS groups additionally have a bare form with no suffix, such as `phone:read:call_recording`.

Provider Exchange covers peering phone numbers. Its two listing endpoints, "List carrier peering phone numbers" and "List peering phone numbers", are mapped to one scope, `phone:read:list_peering_numbers:admin` or `phone:read:list_peering_numbers:master`. Changes to peering numbers are split by action. Adding them takes `phone:write:peering_number`, updating them takes `phone:update:peering_number`, and removing them takes `phone:delete:peering_number`. None of these three appears without `:admin` or `:master`.

Provision Templates has five endpoints and five distinct scopes. Listing templates uses the plural `phone:read:list_provision_templates`, while fetching one uses the singular `phone:read:provision_template`. A template is added with `phone:write:provision_template`, changed with `phone:update:provision_template` and deleted with `phone:delete:provision_template`. As in Provider Exchange, every one of these strings must end in `:admin` or `:master` to match an entry in the file.